**Q: How should my JavaScript client retry when Zoom rate-limits it? I'd love a pattern to copy.**

The rate-limits reference in the Zoom Plugin, a partner-built Claude plugin in Anthropic's knowledge-work-plugins repository, shows `callZoomAPI`. On a 429 it waits until the `Retry-After` date if that header is present, which signals a daily limit. Otherwise it uses exponential backoff, a delay that doubles on each attempt, plus up to 20% random jitter. It throws `'Max retries exceeded'` once the attempts, five by default, run out. The snippet calls a `sleep` helper that it does not define.

```javascript
async function callZoomAPI(url, options, maxRetries = 5) {
  for (let attempt = 0; attempt < maxRetries; attempt++) {
    const response = await fetch(url, options);
    
    if (response.status === 429) {
      // Check for Retry-After (daily limit)
      const retryAfter = response.headers.get('Retry-After');
      if (retryAfter) {
        const retryDate = new Date(retryAfter);
        const waitMs = retryDate - Date.now();
        console.log(`Daily limit hit. Retry after: ${retryAfter}`);
        await sleep(waitMs);
        continue;
      }
      
      // Per-second limit - use exponential backoff
      const delay = Math.pow(2, attempt) * 1000;
      const jitter = delay * 0.2 * Math.random();  // 20% jitter
      console.log(`Rate limited. Retrying in ${delay + jitter}ms`);
      await sleep(delay + jitter);
      continue;
    }
    
    return response;
  }
  
  throw new Error('Max retries exceeded');
}
```